**Operator runbook: the `history` and `retire` tasks for Claude Managed Agents (Java)**

Our internal admin tool has two tasks that act on an agent, the persistent and versioned definition that sessions reference by ID. Both are written with the Anthropic Java SDK and use calls under `client.beta().agents()`.

**Before either task.** Check that you hold the agent ID and not a session ID. Lifecycle calls (`update`, `versions().list` and `archive`) all take the agent ID. A session ID belongs to the other branch of the client, `client.beta().sessions().events()`, where messages are sent.

**Task `history`.** Run this when someone asks which versions exist or when the agent was changed.

```java
for (var version : client.beta().agents().versions().list(agent.id()).autoPager()) {
    System.out.println("Version " + version.version() + ": " + version.updatedAt());
}
```

The list call returns the version history, and `.autoPager()` on its result lets the loop cover all versions. Report both fields to the requester: `version()` names the entry, and `updatedAt()` gives the time it was updated.

**Task `retire`.** Run this once the owning team confirms that the agent should be archived.

```java
var archived = client.beta().agents().archive(agent.id());
System.out.println("Archived at: " + archived.archivedAt().orElseThrow());
```

The call needs the agent's ID and returns an object whose `archivedAt()` value is the time of archiving. Copy the printed line into the ticket before closing it.